**Q: Which Firecrawl team was hurt most by one-person AI sessions, and why?**

Support, according to Anthropic's case study on Firecrawl. Before the company adopted Claude Tag, Anthropic's agent for team channels, most of its AI work took place in sessions that only one person could see, and support felt that cost most.

A single customer question can require code knowledge, account context and product history, so it often pulled several people in. Every time that happened, an engineer had to stop and reconstruct the problem before anyone could begin working on an answer. Support's own requests for better internal tools made it slower still, since each one added another handoff before a customer got an answer.